A reviewer deciding whether Claude may run a browser action needs to see which action it is, which page it targets, and what input it carries. Two of those values, the page URL and the call input, may hold text supplied by the page itself. For that reason, any character outside printable ASCII in them gets escaped first, and only then are they shown alongside the member name. This rule applies to a `confirm` callable that asks a human, in the browser toolset that is in beta in Anthropic's Python and TypeScript SDKs.